**Q: If I already told the product-legal setup interview what I want to do first, does it skip the tour of its features?**

Yes. The cold-start-interview skill in Anthropic's claude-for-legal repository tells Claude to skip the offer if you named a concrete first task during the interview. Otherwise, after writing your practice profile, Claude asks "Want to see what I can help with?" and, if you say yes, shows a tailored list:

- `/product-legal:launch-review` takes a PRD (product requirements document) and produces a review memo against your review framework and risk calibration.
- `/product-legal:is-this-a-problem` triages a Slack question quickly into fine, needs a real look, or stop.
- `/product-legal:marketing-claims-review` checks copy for claims needing substantiation, comparatives, superlatives and promises the product can't keep.